**Claude's role and the client's role in MCP tool calls**

In the Model Context Protocol (MCP) tool-calling flow, Claude and the client have separate jobs. Claude analyzes the tools that are available and decides which one or ones fit the user's question. The client carries out that decision by executing the chosen tools through the MCP server. For example, when the tutorial `weather` server is connected to Claude for Desktop, the choice of `get_forecast` comes from Claude, and the client is the component that runs it through the server.